Suppose you want a Python Agent SDK agent to run on Claude Code's own system prompt with a few instructions of yours added. Select that prompt with `"type": "preset"` and `"preset": "claude_code"`, both mandatory, and place the extra text in `append`, which you may leave out. The dictionary you build this way is a `SystemPromptPreset`.

```python
from claude_agent_sdk import ClaudeAgentOptions

options = ClaudeAgentOptions(
    system_prompt={
        "type": "preset",
        "preset": "claude_code",
        "append": "Add type hints to every function you write.",
    },
)
```